# Incident review: server tools charged twice after a refusal

**Feature involved:** fallback credit (beta, Messages API, header `fallback-credit-2026-07-01`). A refusal can return a `fallback_credit_token`, which lowers the price of retrying on another model.

**What we saw.** A request to `claude-opus-5-5` ran server tools, produced part of an answer, and was refused. Our handler resent the original messages to `claude-opus-4-8` with the token as a plain string and got a 400 error. It then removed the token and tried again. That attempt succeeded, but the tools ran and were billed again.

**Cause of the 400.** The refusal's `stop_details` had `fallback_has_prefill_claim` set to `true`. Once server tools have run and that flag is `true`, the token is good only for a retry that continues the partial response, and ours restarted. An error is the default outcome for a failed token sent as a string.

**Cause of the second charge.** Any retry that begins the answer afresh can execute and bill the same server tools again.

**An option we rejected.** Sending `{"token": token, "mode": "best_effort"}` would have replaced the 400 with an answer at the normal price. That retry still wouldn't have been a continuation, so the tool charges could have repeated.

**Fix.** When the flag is `true`, we append the refused `content` as one final assistant message, leaving out tool calls that have no result and trimming trailing whitespace. The fallback model picks up from there, and finished server tools don't rerun.

**Follow-up.** Redemption also requires the prompt, tools, and thinking blocks to repeat the refused request exactly, so the handler now reuses them unchanged.